**My parser hit a `claude_code_self_hosted_environments_enabled` update with no `previous_value` at all. How should I treat the earlier state?**

Treat it as off by default. For this type, a null or absent `previous_value` means the setting had not been set for the organization, so the default, which is off, applied. Your code can handle the missing field and the explicit null in the same branch.

The type records a change to the organization's Claude Code self-hosted environments setting. It appears in the `updates` array of a `ClaudeOrganizationSettingsUpdated` activity from the Compliance API endpoint `GET /v1/compliance/activities`. The entry below shows the setting turned on after never having been set:

```json
{
  "type": "claude_code_self_hosted_environments_enabled",
  "current_value": true
}
```

Keep this rule specific to the type, because null carries different meanings on other settings.